**Our firm has several staff and bills in more than one currency. I assumed a plugin like Jaz Accounting would be single-user and single-currency out of the box. Is that right?**

No, its listing says the opposite. According to the Jaz Accounting listing in the Claude marketplace, the plugin is "IFRS-first, multi-currency, multi-user by default." That phrase makes three claims. The plugin puts IFRS (International Financial Reporting Standards) first, it works with more than one currency, and it supports more than one user. The same listing describes Jaz Accounting as built for accountants, finance teams and the businesses they serve.